**Q: I turned on telemetry for Claude Code and assumed every attribute would come through. There's no version, no launch method and no repo name. Is the export broken?**

Probably not. Those OpenTelemetry attributes are off by default, and each has its own switch:

- `app.version`, the current Claude Code version, is controlled by `OTEL_METRICS_INCLUDE_VERSION`.
- `app.entrypoint`, how the session was launched, is controlled by `OTEL_METRICS_INCLUDE_ENTRYPOINT`.
- `vcs.repository.url.full`, `vcs.owner.name`, `vcs.repository.name` and `vcs.provider.name` are controlled by `OTEL_METRICS_INCLUDE_REPOSITORY`, which requires Claude Code v2.1.269 or later.

```bash
export OTEL_METRICS_INCLUDE_VERSION=true
export OTEL_METRICS_INCLUDE_ENTRYPOINT=true
export OTEL_METRICS_INCLUDE_REPOSITORY=true
```

Claude Code derives the `vcs.*` values from the repository's `origin` remote, so a session without that remote omits them even with the variable set.